A product engineer notices that builds are stuck although no alarm has fired, and he wonders how a person could get an incident agent's attention. At Anthropic, the on-call process built on Claude Tag has two triggers besides alert monitoring, according to CI engineer Sachin Malhotra's August 18, 2026 article. A member of the CI team can report an issue in the on-call channel. Alternatively, anyone in the company can open an incident through an internal page. If it's marked as a CI infrastructure incident, a Slack channel is provisioned for that incident and the on-call Claude picks it up. Malhotra's key takeaway on detection is that the alerting process is deterministic, while on-call escalation has both deterministic and agentic paths.